**Access request ticket: an Analytics API key for the reporting service**

*Requested by:* the business intelligence team of a Claude Enterprise organization.

*Assignee:* the organization's primary owner. The ticket cannot be delegated, because only that role can switch on the Analytics API and create Analytics API keys. An organization admin creates a different credential, the Console Admin API key for the Claude Code Analytics API, and that key is not what this ticket asks for.

*Work for the assignee*

1. In claude.ai, open **Organization settings**, then **API** (https://claude.ai/admin-settings/api-access).
2. Turn on the **Analytics API** toggle.
3. Under **Keys**, click **Create key**.
4. Give the key a name and select the `read:analytics` scope.
5. Click **Create**, copy the secret that appears and store it in the secrets manager.

*How the team will use the key*

The reporting service calls the Claude Enterprise Analytics API with cURL. Its endpoints sit beneath this base path:

```
https://api.anthropic.com/v1/organizations/analytics/
```

Each request carries the key in the `x-api-key` header and also includes the `anthropic-version` header.

*Scope check*

The credential produced here is an Enterprise Admin API key limited to `read:analytics`. The team's planned token spend report needs no additional key, since this one is accepted by the Usage and Cost Analytics API too. The team also mentioned calling the Admin API endpoints for members and invites. Those calls are outside this ticket, because an Enterprise Admin API key needs scopes other than `read:analytics` for them.